A sales manager is told to give his AI system more background before asking for an account review. He assumes this means typing a much longer message, though most of what matters lives in deal records, team chats and a folder of call notes.

The term for this background is context, the information Claude works from. In Claude Cowork, Anthropic's agentic AI system for knowledge work, context has three parts: the user's prompt, whatever files and folders have been shared, and any tools that have been connected, such as Asana, Hubspot, Jira, Slack, or others. The manager can write his prompt, share the folder of call notes, and connect Hubspot and Slack. Anthropic notes that sharing additional context lets Claude search a wider base of knowledge than would fit in a prompt.